# Questions and Answers: Reading `anthropic_federation_rule` Correctly

The Anthropic Terraform provider (public beta) offers `anthropic_federation_rule`, a data source for federation rules, which mint OAuth access tokens for external OIDC identities. Several of its values need interpreting.

**Is the rule's ID required for a lookup?**
No. `federation_rule_id` is optional, and so is the other argument, `find_one_by`. Setting `issuer_id` inside `find_one_by` filters to rules that reference a given federation issuer.

**Does a `find_one_by` lookup include archived rules?**
Not by default. The boolean `include_archived` defaults to false, and setting it to true brings in archived resources.

**Does `workspace_ids` always show where a rule is enabled?**
It lists the tagged IDs of the workspaces that the rule is enabled for, with two caveats. An older rule that carries only the legacy `workspace_id` binding may show an empty list. A rule with `applies_to_all_workspaces` set to true may show entries that are ignored at exchange time.

**Are new workspaces covered by an existing rule?**
They are when `applies_to_all_workspaces` is true. Such a rule is enabled for every workspace in the organization, including workspaces created after the rule.

**Why might a token live for less time than `token_lifetime_seconds` says?**
That attribute gives the lifetime in seconds of access tokens minted via the rule, but a cap applies:

```
max(60, min(this value, 2 × remaining assertion validity))
```

If the attribute were 3600 and the assertion had 600 seconds of validity left, the cap would be 1200 seconds. The outer `max` keeps the cap from falling below 60 seconds, so an assertion with 10 seconds left gives a cap of 60.